A pottery studio's kiln scheduler answers Claude's lookups by writing ordinary chat text such as "Kiln B is free Tuesday," one message per lookup. Nothing in those messages says which request each one answers.

The Claude API has a `tool_result` block for this, and the Go SDK builds it with `anthropic.NewToolResultBlock(toolUseID, content, isError)`. The first argument is `block.ID`, the `tool_use_id` of the call being answered. The second is the output, and the last is `false` for a call that succeeded. Collect the blocks in a slice, then send them together in one user turn:

```go
toolResults := []anthropic.ContentBlockParamUnion{}
// inside the loop over resp.Content, for each anthropic.ToolUseBlock:
toolResults = append(toolResults,
    anthropic.NewToolResultBlock(block.ID, result, false))

// after that loop, if toolResults is not empty:
messages = append(messages, anthropic.NewUserMessage(toolResults...))
```

`NewUserMessage` is variadic, so three kiln lookups from one reply go back as three blocks in a single message.